When adaptive thinking is in use on Claude Platform, the length of Claude's reasoning follows from how complex the input is and whether reasoning would make the answer better. A factual question can come back without any thinking block, whereas a multistep problem gets a long one. One test at the default effort measured 0–6 thinking tokens for a question about a capital city and 90–163 for a pricing problem with two options.